# Worked example: packing for Denver with the TypeScript tool runner (beta)

A traveler wants today's weather and the outlook for a three-day trip. The Claude TypeScript SDK's tool runner, which is in beta, answers this with two tools and no handwritten loop.

Start by installing Zod, the TypeScript library for declaring and validating data shapes. The runner's recommended helper, `betaZodTool()`, needs version 3.25.0 or newer, which a fresh install supplies:

```bash
npm install zod
```

Each tool gets a `name`, a `description`, an `inputSchema` and a `run` function. In the code below, `client` is an existing SDK client, and the two hardcoded lookups stand in for a weather service.

```typescript
import { betaZodTool } from "@anthropic-ai/sdk/helpers/beta/zod";
import { z } from "zod";

const getWeather = (city) => `${city} today: 34F, snow flurries`;
const getForecast = (city) => `${city}, next three days: 38F, 45F, and 52F, sunny`;

const weatherTool = betaZodTool({
  name: "get_weather",
  description: "Get today's current weather for a city.",
  inputSchema: z.object({
    city: z.string().describe("The city to check"),
  }),
  run: async ({ city }) => getWeather(city),
});

const forecastTool = betaZodTool({
  name: "get_forecast",
  description: "Get the weather forecast for the next few days for a city.",
  inputSchema: z.object({
    city: z.string().describe("The city to check"),
  }),
  run: async ({ city }) => getForecast(city),
});

const runner = client.beta.messages.toolRunner({
  model: "claude-sonnet-5",
  max_tokens: 1024,
  messages: [
    {
      role: "user",
      content:
        "I'm packing for a three-day trip to Denver. What's the weather today and over the next few days?",
    },
  ],
  tools: [weatherTool, forecastTool],
});

const finalMessage = await runner;
for (const block of finalMessage.content) {
  if (block.type === "text") console.log(block.text);
}
```

No line tells the model which tool to use. `claude-sonnet-5` matches "today" and "the next few days" against the two descriptions and calls `get_weather` and `get_forecast`, in one turn on some runs and in sequence on others. The `await` resolves after those calls have settled, and the printed `text` blocks hold the advice: pack layers, expect snow flurries today, and count on warming through the week.